Three hours after submitting a big job, a wedding venue directory's developer still has nothing to download. The last run, which also had Claude condense venue brochures, was done before lunch.

The Message Batches API opens access to results at the earlier of two moments: when all messages in the batch have completed, or when 24 hours have passed. Most batches complete within 1 hour, but that is typical timing and not a promise. Processing might slow down because of current demand and because of the developer's own request volume. When that happens, more requests might expire after 24 hours.

The directory's code should keep polling the batch status, allow for a wait of up to 24 hours, and check for expired requests once results are accessible.